Samira, a technical writer, has been asked to improve the text that an agent reads about her company's tools. The names seem obvious enough, so she is unsure what to add.

The Claude Cookbook "Tool evaluation" notebook lets the agent tell her. Its prompt asks the model to comment on tool names, input parameters and descriptions inside `<feedback>` tags. In the sample report (September 10, 2025), `claude-sonnet-4-6` reviewed a Python tool whose definition began like this:

```python
"name": "calculator",
"description": "",
```

The agent found the name "calculator" clear and descriptive. It criticized the missing tool description and called the `expression` parameter not well documented. Its recommendations were to document which operations and functions are supported and to include examples of valid expressions.

Samira runs her tools through the notebook and starts her edits with those two items.